An apprentice asks about a minor jam on a labeler. No hazard was flagged, so he is puzzled that the reply still begins with a reminder about locking the machine out.

The reminder is required. The breakdown-diagnosis skill in Claude for Manufacturing tells Claude to open every diagnosis, whether or not a safety flag is set, with this exact line:

"Follow your plant's lockout procedure before anyone works on this machine. This is not a safety assessment."

A false safety flag never removes the line, and no step that sends anyone to the machine may appear above it. The skill's concern is that a technician reading a list of likely causes is already reaching for tools. The apprentice should take the wording literally: the diagnosis is not a safety assessment, and his plant's lockout procedure comes first.